# How to Configure and Start the Zoom Plugin's Example WebSocket Client

The WebSocket connection reference in the Zoom plugin (partner-built, in Anthropic's knowledge-work-plugins repository on GitHub) gives a complete JavaScript class named `ZoomWebSocketClient`. These steps cover what it needs in order to run.

**1. Load the two packages.** The class depends on `ws` for the socket and `axios` for HTTP.

```javascript
const WebSocket = require('ws');
const axios = require('axios');
```

**2. Supply four settings.** Each one is read from an environment variable.

```javascript
const client = new ZoomWebSocketClient({
  accountId: process.env.ZOOM_ACCOUNT_ID,
  clientId: process.env.ZOOM_CLIENT_ID,
  clientSecret: process.env.ZOOM_CLIENT_SECRET,
  subscriptionId: process.env.ZOOM_SUBSCRIPTION_ID
});
```

**3. Know how the credentials are used.** The `getAccessToken()` method requests a Server-to-Server (S2S) OAuth token. It joins `clientId` and `clientSecret` with a colon, encodes the result in base64 as `credentials`, and sends this request:

```javascript
const response = await axios.post(
  'https://zoom.us/oauth/token',
  new URLSearchParams({
    grant_type: 'account_credentials',
    account_id: this.config.accountId
  }),
  {
    headers: {
      'Authorization': `Basic ${credentials}`,
      'Content-Type': 'application/x-www-form-urlencoded'
    }
  }
);

this.accessToken = response.data.access_token;
this.tokenExpiry = Date.now() + (response.data.expires_in * 1000);
```

The response's `access_token` is kept on the client. The expiry time is the current time plus `expires_in` multiplied by 1000, which converts seconds to milliseconds.

**4. Register handlers, then connect.** The usage example listens for three Zoom events and reads a different field from each payload.

```javascript
client.on('meeting.started', (payload) => {
  console.log(`Meeting started: ${payload.object.topic}`);
});

client.on('meeting.ended', (payload) => {
  console.log(`Meeting ended: ${payload.object.uuid}`);
});

client.on('meeting.participant_joined', (payload) => {
  console.log(`Participant joined: ${payload.object.participant.user_name}`);
});

client.connect();
```

A started meeting logs its topic, an ended meeting logs its UUID, and a joining participant is logged by user name. The call to `client.connect()` comes last, after all three handlers are in place.